A customer that wants Claude's family of models inside its own data center can have them there as an on-premises deployment. The data center belongs to the customer, while the infrastructure is built and operated by AWS. The route for running Claude this way is AWS AI Factories.